**Q: Our Agent Skill worked fine last month and nobody has edited it. Why would we bother rerunning evals on it?**

An unedited skill can still change its behavior. Anthropic points out that as models and the infrastructure around them evolve, a skill that worked well last month might behave differently today. Catching such quality regressions is the first of two important uses Anthropic names for evals, the tests that skill-creator helps you write to check Claude does what you expect for a given prompt. Running your evals against a new model gives an early signal that something has shifted before it affects your team's work. The second use Anthropic names is knowing when general model capabilities have outgrown a skill.